Order matters for a Claude Platform company whose customer-serving organization is separate from its internal one. First, the customer-serving organization applies. Second, Anthropic approves. Third, the internal organization gets linked, as can the company's other Claude organizations. Visiting the Verification Portal from the internal organization before that point risks blocking the link. This sequence belongs to the application for Enterprise Frontier Safeguards (EFS), which is in beta.